A junior associate has ten minutes before a distribution agreement goes out and asks where a last look is best spent. The other company appears under a brand name in the emails and under a longer name in the contract.

The tips in the /signature-request skill, part of Anthropic's Legal Productivity Plugin, point to that spot. The first tip reads: "**Check entity names carefully** — The most common signing error is incorrect legal entity names." According to the skill, this mistake occurs more often than any other at signing, which is the reason for checking names carefully before sending.

The skill's pre-signature checklist carries the same point as an item: "Correct legal entity names on signature blocks". The associate should confirm that each signature block on the agreement shows the party's correct legal entity name.